**Does upgrading to a newer Claude model save money or just improve quality? I keep hearing both.**

It depends on your workload's regime. Whether the work is ordinary or frontier-hard decides if upgrading is a cost lever or a quality lever, and one bounded probe tells you which regime you are in. That probe is the entry cell of a model and effort cost search: the highest cost-plausible new-generation tier, run at low effort against a quality floor you set beforehand. In two measured migrations the outcomes split. On the ordinary-workload eval the entry cell passed at low effort. On the frontier-hard eval it failed the floor, and the same tier needed medium effort to pass. Run the probe on your own eval.